**Q: Two messages to write today: one to a contact who stopped replying, one to an executive. What tone does the Common Room plugin recommend for each?**

The tone table in the formats guide of the Common Room plugin's compose-outreach skill covers both cases. Re-engagement, which the table applies to a contact who "went dark", should be casual and low-pressure. The approach is to keep the message short, acknowledge the gap and make an easy ask. Executive outreach calls for a different register: "Formal, concise, outcome-focused". For an executive, the table says to lead with business impact, not product, so the message opens on an outcome for the business and not on a description of features.